`ZoomVideoSDKVideoAspect_PanAndScan` and `ZoomVideoSDKResolution_Auto` are the two settings that the Zoom plugin's Windows Video SDK example marks as recommended for Canvas API rendering, where the SDK draws video directly into a window. PanAndScan is a smart crop described as the balanced aspect ratio option. Auto leaves the choice of resolution to the SDK. The example passes both when subscribing to self video.

```cpp
ZoomVideoSDKErrors err = m_selfCanvas->subscribeWithView(
    m_selfVideoWindow,
    ZoomVideoSDKVideoAspect_PanAndScan,
    ZoomVideoSDKResolution_Auto
);
```